# Glossary: values you meet in a claude.ai project cost report

The terms below appear in Usage and Cost Analytics API reports grouped by project or project tag, a beta capability for Claude Enterprise organizations with access to project tags.

**Project tag.** A label that an organization puts on a claude.ai project. It pairs a tag key, such as `cost_code`, with a value, such as `CC-4410`.

**`claude_proj_` ID.** One of two ID prefixes in a row's `claude_project_id`. Reports show IDs and not names. For this prefix, the name comes from Get Chat Project Usage in the Claude Enterprise Analytics API, called with the Analytics API key that fetched the report. That endpoint can leave a project unnamed.

**`chan_` ID.** The prefix for the new projects experience. Get Project Usage, in the same API and with the same key, supplies these names, and it too can return a project without one.

**Upgraded project.** A project moved to the new projects experience. A report can list it under two IDs, which means two rows for what people think of as one project.

**`null` project.** The marker for usage that has no project. Part of the cost of each claude.ai Research run is listed this way, as is most usage from before reporting by project was available to the organization. A chargeback process needs a plan for this cost.

**Self-reported attribution.** The link between work and its project or tag comes from people: they choose the project for their work and the tags on that project. Claude does not check that the work belongs to either.